# Troubleshooting: Claude agent attempts fail after the output cap was lowered

**Symptom.** An agent loop on the Claude API solves fewer repository tasks after its output cap (the most tokens one turn may generate) was cut to around 16,384, even though nearly every turn is far shorter than that.

**Likely cause.** A cap applies per turn, but an attempt spans many turns, and one long turn can decide the result. Anthropic's internal cap benchmark shows this. It ran about 130 repository tasks through a plain API agent loop, one attempt each, at caps of 16,384, 64,000 and 128,000 tokens. In its Claude Opus 5.5 and Claude Fable 5.2 runs, reaching the cap on a turn ended the attempt.

Long turns were uncommon. With the cap at 128,000, the share of turns above 16,384 tokens was:

- Claude Fable 5.1: 0.46%
- Claude Opus 5.5: 0.56%
- Claude Fable 5.2: 1.7%, or 303 of 17,750 turns

Even so, the 16,384-token cap ended many attempts, and few of them passed: 1 of 66 for Opus 5.5, 9 of 117 for Fable 5.1 and 20 of 226 for Fable 5.2.

**How to confirm.** Count attempts that the cap ended, not the average turn length, and check how many of them failed.

**Fix.** Raise the cap and rerun your tasks.

**When the cap is not the cause.** If few attempts reach the cap, look elsewhere. Some workloads showed no loss: on a 100-problem SWE-bench Pro subset, Claude Fable 5.1 at its default effort scored 94 of 100 under a 16,384-token cap and the same under a 64,000-token cap.